**Q: What goes at the top of the header for a Zoom auth listener on Windows?**

The `AuthServiceEventListener.h` template in the Zoom plugin's Windows Meeting SDK guide opens with `#pragma once`. Four includes follow in this order: `<windows.h>`, `<cstdint>`, `<auth_service_interface.h>` and `<iostream>`. The file then declares `using namespace ZOOM_SDK_NAMESPACE;` and defines the listener class, `AuthServiceEventListener`, which inherits publicly from `IAuthServiceEvent`, the SDK's interface for authentication events. The class body holds a constructor, the six required method overrides and a private callback member.

```cpp
#pragma once
#include <windows.h>
#include <cstdint>
#include <auth_service_interface.h>
#include <iostream>

using namespace ZOOM_SDK_NAMESPACE;

class AuthServiceEventListener : public IAuthServiceEvent {
```